`client.Files.Upload()` in the Anthropic Go SDK accepts content from memory as well as a file from disk, since the `File` field of `anthropic.FileUploadParams` is an upload parameter typed as `io.Reader`. A string wrapped in `strings.NewReader` qualifies, and `anthropic.File()` supplies its file name and content type. The returned `fileMetadata.ID` holds the ID of the uploaded file.

```go
fileMetadata, err := client.Files.Upload(context.TODO(), anthropic.FileUploadParams{
	File: anthropic.File(strings.NewReader("my file contents"), "custom-name.json", "application/json"),
})
if err != nil {
	panic(err)
}
fmt.Println(fileMetadata.ID)
```